Five `comments_status` values are defined for the Compliance API's Security posture response, each explaining a `null` attestation `comment`. `not_permitted`: the key has neither `read:compliance_user_data` nor `read:org_audit`, so every `comment` and `attested_by` is `null`. `requires_organization_key`: the key was not created in the organization, and retrying does not help. `available`: comments were read, so none exists or it was saved moments ago. `not_enabled`: comments are not returned for the organization. `unavailable`: reading failed; a later request might succeed, though some causes last until the customer acts. Read unknown values as `unavailable`. The endpoint itself returns only `not_enabled` or `not_permitted`.